Priya maintains a logistics company's backend and has Claude answering pull request comments through the company's AWS account. One vague request kept Claude working far longer than she expected, and she wants a ceiling on how long each run goes and what it costs.

Claude Code GitHub Actions has a flag for this. Adding `--max-turns` to the `claude_args` input of the `anthropics/claude-code-action` step bounds run length and cost. It works with every supported cloud provider: Amazon Bedrock, Google Cloud's Agent Platform, and Microsoft Foundry. On Bedrock, Priya appends it after the model flag, here with 10 as her chosen value:

```yaml
- uses: anthropics/claude-code-action@v1
  with:
    github_token: ${{ steps.app-token.outputs.token }}
    use_bedrock: "true"
    claude_args: '--model us.anthropic.claude-sonnet-4-6 --max-turns 10'
```

A team that uses `use_vertex: "true"` or `use_foundry: "true"` adds the same flag to its own `claude_args` line.